**What cuts off a Claude response mid-stream for policy reasons, and who notices?**

I'm onboarding to a team with several Claude apps and keep hearing about this.

**Answer:** The cause is safety classifiers. They check a Claude response as it streams and can stop it for a possible policy violation, which ends the stream as a refusal, sometimes after part of the text has been shown.

An app is affected if it does any of these four things:

- displays text to users as it arrives
- acts on partial output, a tool call for example, before the response is finished
- carries on a conversation after a stream stopped early
- follows the events of a Managed Agents (beta) session

The handler in such an app has to detect the refusal and discard the partial text.